Getting the most out of Claude Cowork means giving it a link to the apps, services, and data sources a person works with. A team that uses M365, Slack, or Google Workspace, for example, can tie those tools to Claude so that it has what it needs for delegated, multi-step tasks. The feature that makes these links is called connectors.